**Inference works in my Claude Desktop on 3P Code sessions, so the proxy must be fine. Why do web fetches and MCP connections still fail?**

Working inference doesn't prove that other traffic can get through. In Code sessions, the agent (the Claude Code engine) makes its own web fetches and remote MCP connections, and its proxy is chosen by asking the OS or PAC (proxy auto-configuration) script about the inference endpoint only. That leaves two explanations. The proxy resolved for the inference endpoint may not carry web fetch or MCP traffic. Or the answer for that endpoint was `DIRECT`, so the agent has no proxy. A `Resolved system proxy for Code sessions` line in `main.log` shows which proxy the agent was handed.